`BackgroundTaskSummary` and `SessionCronSummary` are the element types of the optional `background_tasks` and `session_crons` arrays that `Stop` and `SubagentStop` hooks receive in the TypeScript Agent SDK. A task summary always has `id`, `type`, `status` and `description`, with five optional strings besides. A cron summary has four required fields, of which `recurring` is the only boolean.

```typescript
type BackgroundTaskSummary = {
  id: string;
  type: string;
  status: string;
  description: string;
  command?: string;
  agent_type?: string;
  server?: string;
  tool?: string;
  name?: string;
};

type SessionCronSummary = {
  id: string;
  schedule: string;
  recurring: boolean;
  prompt: string;
};
```